**The keep-or-revert decision after each round**

The keep-or-revert decision in `/claude-api hillclimb`, the workflow for improving a Claude-powered app against a fixed eval, compares how two scores moved. The train split holds the cases read while iterating, and the test split holds the rest.

- Train rose and test did not: the change overfit, so revert it.
- The round regressed on train too: revert before the next round begins.
- Train fell while test rose: at low rep counts this is noise, so keep the change only if a second run shows the same pattern.